# Reading the logs of a Managed Agents tool loop

An operator on call sees three kinds of log line from a TypeScript client based on Anthropic's reference custom tool loop for Claude Managed Agents (`@anthropic-ai/sdk` 1.19.0 or later). The loop talks to the API through `client.withOptions({ maxRetries: 10 }).beta.sessions`, named `sessions` here.

## Send messages

These come from `sessions.events.send(session.id, { events: [event] }, { signal })`.

- `Send failed, retrying in 10 seconds` means an `Anthropic.APIError` with status 408, 409, 429 or 5xx. An error without a status is counted as 500.
- `Send refused, so dropping it` means some other status below 500, apart from 401 and 403. A retry cannot change that answer, as when the session was archived, so the event is abandoned.

Neither line appears for 401, 403, an aborted signal or an error that is not an `Anthropic.APIError`. Those are rethrown.

## Stream messages

`Stream failed, reconnecting` follows any error while reading an open stream. The loop does not filter by type here, because some runtimes raise their own error when a stream times out.

## Connection messages

`Connecting failed, retrying` covers `sessions.events.stream`, `sessions.retrieve` and `sessions.events.list`. It appears only for an `Anthropic.APIError` with 408, 409, 429, 5xx or no status, and everything else is thrown. A `finally` block calls `stream?.controller.abort()`, and the next attempt starts after 1 second.

## The failure that is not logged

An exception inside your own tool goes to the agent. The loop sends a `user.custom_tool_result` with `custom_tool_use_id: call.id`, `is_error: true` and one text block reading `Tool failed: ${error}`. A tool that succeeds with empty output is sent as "(no output)".